**Troubleshooting MCP tool results**

These entries apply to servers and clients that implement Model Context Protocol (MCP) specification version 2026-07-28.

**A tool returned a link, but `resources/list` does not include it.** This is permitted. A tool MAY return a `resource_link` item, such as `{"type": "resource_link", "uri": "file:///project/src/main.rs", "name": "main.rs", "description": "Primary application entry point", "mimeType": "text/x-rust"}`, with no guarantee that the resource is listed by `resources/list`. The client works from the URI in the item, which it can fetch or subscribe to.

**The server embeds files in results but has no `resources` capability.** An embedded resource is an item shaped like `{"type": "resource", "resource": {"uri": "file:///project/src/main.rs", "mimeType": "text/x-rust", "text": "..."}}`, which delivers additional context or data under a suitable URI scheme. Embedding is optional, but a server that does it SHOULD implement the `resources` capability, so add that support.

**An image or audio item was built with a file path in `data`.** For `"type": "image"` and `"type": "audio"`, the `data` field holds base64-encoded data and is accompanied by a `mimeType`. Correct items look like `{"type": "image", "data": "base64-encoded-data", "mimeType": "image/png"}` and `{"type": "audio", "data": "base64-encoded-audio-data", "mimeType": "audio/wav"}`.

**Someone expected `structuredContent` to constrain what the model writes.** The expectation comes from a similar name. LLM "structured outputs" means schema-constrained model generation. The `structuredContent` field of an MCP tool result is data that the server produces when the tool runs, and it has no connection to that feature.